Tool runner (beta) releases older than `anthropic` 1.1.0 for Python and `@anthropic-ai/sdk` 0.121.0 for TypeScript do not resume paused turns. When the Claude API returns `stop_reason: "pause_turn"`, signaling that its server-side tool loop hit the iteration limit, these runners end and return the paused response as the final message. No error is raised. On such releases, handle `pause_turn` in a manual loop.